US dollars are the only currency in which a Claude Managed Agents session's spending can be capped, and the spending that counts toward the cap is measured at list prices. Both rules apply to the `budget` field of the sessions API in the `managed-agents-2026-04-01` beta. Set `currency` to `"USD"` inside `max_list_cost`, and give the amount as a string of cents ($40.00 here).

```json
"budget": {
  "type": "limit",
  "max_list_cost": { "amount": "4000", "currency": "USD" }
}
```